**Q: My AWS KMS key now shows up in the Claude Console list. How do I know Anthropic can actually use it?**

Run the verification check. On Claude Platform, a customer-managed encryption key (CMEK) that you've added appears in the **Encryption keys** list on the Data retention page. Click **Verify** beside it. A passing check displays **Connected**, and a failing one displays **Connection failed**. For a failure, turn to the CMEK troubleshooting guidance for AWS KMS. One known cause is a key policy that lacks the `kms:EncryptionContext:anthropic:org_uuid` condition. Expect some noise in AWS too: every check of the key in Claude writes four access-denied errors to CloudTrail, and these are expected. After **Connected** appears, the next step is attaching the key to a workspace.